**Claude Design project files went back to an older state overnight. Is a rollback audited?**

Rollbacks have their own activity type in the Compliance API: `design_project_version_restored`. The feed at `GET /v1/compliance/activities` records it when a Claude Design project's working tree (its current set of files) is rolled back to a previously saved version. The restore replaces the current files with the files of that saved version. Match on `design_project_id`, which identifies the restored project with a value like "design_proj_01HX...", then read `actor` for who did it and the optional `created_at` for the time.

```
GET /v1/compliance/activities?activity_types[]=design_project_version_restored
```